**The 10-minute limit on downloading the Claude Code binary**

Ten minutes is how long `claude update` or `claude install` gives the Claude Code binary to finish downloading. A transfer that remains connected but runs past that limit fails, and the remedy is to move to a faster or less throttled network and repeat `claude update` there. The error text for this case is `Download timed out: exceeded the total deadline`.